# Troubleshooting Claude's GitHub integration

**The + menu in a chat has no Add from GitHub entry.** The entry stays hidden until your GitHub account is connected to Claude. Visit https://claude.ai/customize/connectors/integration-github and select whichever of **Connect** or **Add** is shown for GitHub. On Team and Enterprise plans, GitHub must be turned on for the organization before you can connect.

**GitHub is dimmed in a project.** A project is a workspace where chats share background documents. If the option reads **Only accessible from private projects**, the project has been shared with other people. Repository content can be added only to a project you haven't shared.

**The dialog says "Claude cannot access that resource. If you know that it exists, you may first need to grant or request access here."** The **Add content from GitHub** dialog shows this message when you pick, or paste the URL of, a private repository that Claude can't reach yet. Select **here** to open the Claude GitHub App installation page on GitHub, which offers two paths:

- Grant access yourself, to all of your repositories or to specific ones.
- Request access, if a GitHub organization that you don't administer owns the repository. GitHub emails a notification to that organization's administrators.

Once access is granted, pick the repository again.

**A repository's preview has vanished from a project.** This happens when you lose access to the repository. Its contents can no longer be viewed in the projects where it was added, and your conversation history remains.